Two weeks into a rollout, a marketing manager named Dele asks why Claude can find pages in the team wiki but cannot update them. He suspects a setup mistake and wants the administrator to fix it that afternoon.

Nothing is broken. His Claude Enterprise administrator added the wiki connector, the link that gives Claude access to that application, at read-only depth, which is the usual starting point. Write access lets Claude change the system while acting as the member, including changing or overwriting information, so it commonly arrives later than read access.

The pattern has two conditions. First, a workflow demonstrates the need, which for Dele means showing the page updates his team's work actually requires. Second, the risk owner, the person who owns the data risk, signs off. Once both are met, the administrator can move his group to read-write.